Range normalization in the IP allowlist endpoints of the Claude Admin API (beta) rewrites each entry you send. `203.0.113.5/24` is stored as `203.0.113.0/24`, `203.0.113.5` as `203.0.113.5/32`, and `2001:DB8:0:0::/48` as `2001:db8::/48`. Account for this when comparing the list with your own copy. The `ip_ranges_version` value, which identifies a list, is determined by the ranges alone. Identical lists therefore share a version, with the allowlist on or off.